An unsuccessful attempt to access an artifact in Claude is captured in the Claude API's compliance activity feed at `GET /v1/compliance/activities`. The entry can say which artifact was targeted (`claude_artifact_id`), which version of it the user wanted (`claude_artifact_version_id`) and why the attempt was denied (`reason`). None of those details is guaranteed: the two identifiers appear when they are known, and the denial reason appears when one was recorded. Such entries have the type `claude_artifact_access_failed` and use the `ClaudeArtifactAccessFailed` object.